A JWKS endpoint publishes an issuer's keys, and Anthropic needs those keys to validate signatures on Kubernetes tokens in Claude API Workload Identity Federation (WIF). One way to satisfy this prerequisite is an endpoint reachable from the public internet over HTTPS on port 443. The alternative is to fetch the JWKS from inside the cluster and register it with Anthropic in `inline` mode. Either one of the two is sufficient.